**MCP Inspector 2.21.0 and Server Cards**

MCP Inspector 2.21.0 is the version from which the Inspector's web client works with Server Cards, the static JSON documents that describe a remote MCP server before any protocol exchange. From that version on, the web client does three things with them. It imports a server from its card, it shows a connected server's card beside the live connection, and it checks how a card is hosted. The card stays advisory, so live values win on any disagreement.